A call center director wants to fire an agent for poor numbers. There are no written warnings, another agent with the same numbers is staying, and the handbook describes steps that were skipped.

Those facts match three default high-risk flags in the termination-review skill, part of the employment-legal plugin in Anthropic's anthropics/claude-for-legal repository.

**Thin documentation.** For a performance termination, the skill asks whether there is a PIP (performance improvement plan), written warnings or documented feedback. Without them there is a "Why now?" problem.

**Comparator problem.** Someone else doing the same thing and not being terminated signals disparate treatment.

**Contract/handbook promise.** An offer letter, handbook or any other writing that promises a process not being followed signals breach.

The skill tells Claude to escalate before the termination proceeds if any one of them fires.